# Decision guide: resource templates or roots in MCP?

Resource templates and roots both involve URIs, and their examples both use `file://`, so they are easy to confuse. In Model Context Protocol (MCP) version 2026-07-28 they run in opposite directions and have different status.

| | Resource templates | Roots |
|---|---|---|
| Method | `resources/templates/list` | `roots/list` |
| Sent by | Client | Server |
| Answered by | Server | Client |
| Delivers | URI patterns | Root URIs |

## Choose a resource template when the server has something to offer

A server that wants to describe the resources it makes available publishes a `ResourceTemplate`. The required `uriTemplate` field holds an RFC 6570 URI template such as `file:///{path}`, which can be used to construct resource URIs.

## Roots apply when the server needs to learn where to work

With `roots/list`, whose type is `ListRootsRequest`, a server asks the client for a list of root URIs. These identify specific directories or files to operate on, for instance a set of repositories. A server typically sends the request in two situations: it needs to understand the file system structure, or it needs to access specific locations that the client has permission to read from.

## Weigh the deprecation before depending on roots

`ListRootsRequest`, `ListRootsResult` and `Root` were deprecated as of protocol version 2026-07-28, under SEP-2577. They stay in the specification for at least twelve months. A team that already implements roots still has defined types to work against during that period, while a team designing a new server should count the deprecation as a cost of relying on `roots/list`.